Debugging a meal-delivery complaint sorter, an engineer tries to replay a failed request from the shell. The app supplies tokens through its own function, so she hunts for a matching command-line flag and also points `--base-url` at a test server.

Neither approach works when the `ant` CLI uses Claude Models on Google Cloud (Anthropic managed). The CLI always gets its Google access token from Application Default Credentials (ADC). It accepts no token provider, no credentials object and no setting to skip authentication, unlike the SDK client. Setting up ADC locally is the way in:

```bash
gcloud auth application-default login
```

The CLI also doesn't send these requests to `--base-url` or `ANTHROPIC_BASE_URL`, which matches the SDK client's behavior. Its base URL flag for this platform is `--google-cloud-base-url`.